Sam, a freelance web developer who uses Claude Code with a screen reader, wants control over how he is alerted when Claude needs him. He has gone through his terminal application's preferences and wonders whether Claude Code has a setting of its own.

It does. Claude Code has its own notification channel, and Sam sets it with the `/config` command, under notifications:

```
/config
```

The terminal application's bell setting is a second place that matters. In screen reader mode, the plain-text mode available from Claude Code version 2.1.181, the terminal's alert sound plays when a reply finishes, a permission prompt appears, or a long-running tool finishes. Some terminals keep that sound off by default, so silence calls for a check of the terminal's bell setting.